**Do I have to close my event stream and call some separate approvals method to confirm a tool? I've only ever sent chat text to Claude Managed Agents sessions from Java.**

No on both counts. A tool confirmation, your answer to a paused tool call, travels the same route as a user message. You add it through `EventSendParams.builder().addEvent(...)` and pass the result to `client.beta().sessions().events().send(session.id(), ...)`. Only the event inside differs, and `send` can be called while the stream is open.

```java
// A user message
client.beta().sessions().events().send(session.id(), EventSendParams.builder()
    .addEvent(BetaManagedAgentsUserMessageEventParams.builder()
        .addTextContent("List the failing tests")
        .build())
    .build());

// A tool confirmation; toolUseId is the tool-use event's id()
client.beta().sessions().events().send(session.id(), EventSendParams.builder()
    .addEvent(BetaManagedAgentsUserToolConfirmationEventParams.builder()
        .toolUseId(toolUseId)
        .result(BetaManagedAgentsUserToolConfirmationEventParams.Result.ALLOW)
        .build())
    .build());
```